**Will my users notice anything if I turn on our own encryption key in Claude Enterprise? I'd like a dry run.**

They may well notice. Adding a customer-managed encryption key (CMEK) on Claude Enterprise turns off or changes some features, and it does so for every user in the organization. For a trial, set up CMEK in a separate organization rather than the one that people work in.

A dry run in your main organization isn't possible, because CMEK applies to the whole organization and adding the key, such as one from Azure Key Vault, can't be undone. Find out which features are affected before you start, and tell your users what changed once the key is in place.